To test a legacy chat backend without calling Claude, Andre wants to write a stand-in for the conversation object, and he needs to know exactly what that object exposes. The backend uses the V2 session API on TypeScript Agent SDK 0.2.x.

The object's type is `SDKSession`, an interface with four members:

```typescript
interface SDKSession {
  readonly sessionId: string;
  send(message: string | SDKUserMessage): Promise<void>;
  stream(): AsyncGenerator<SDKMessage, void>;
  close(): void;
}
```

`sessionId` is a read-only string. `send()` accepts either plain text or an `SDKUserMessage` and resolves with no value, so replies arrive only through `stream()`, an async generator of `SDKMessage` values. `close()` ends the session and returns nothing.

Andre's stand-in is useful only while the backend stays on 0.2.x. V2 is no longer supported, and Agent SDK 0.3.142 removes the `SDKSession` type; migration goes to the `query()` API.